Asking for more information rather than denying, and approving only when a request is clearly supported, is the stated goal that governs the Prior Authorization Review Skill by default. This Claude Code skill, published in Anthropic's anthropics/healthcare repository, drafts recommendations on providers' prior authorization requests for payer professionals to review and sign off. A request with problems is therefore held as PENDING while more information is sought. The skill's `references/rubric.md` file calls this default policy "Lenient Mode".